**Resumable Messages: beta terms and troubleshooting priority**

Resumable Messages is a beta feature of Claude Platform, and its beta header is `resumption-2026-10-08`. It is provided under the customer's agreement with Anthropic, for example the Commercial Terms of Service, together with the Beta Services section of the Service Specific Terms. Once a request enables the feature, its troubleshooting fixes take the place of the steps that other features give for the same stop.